The agent configuration is what a Claude Managed Agents session runs. Five things go into it: the model, the system prompt, the tools, the MCP servers and the skills. It has two properties beyond its contents. A configuration is reusable, so more than one session can run the same one, and it is also versioned.